**How to run your personal benchmark twice in Claude**

This procedure comes from "Run it twice," lesson 38 (3 minutes) of the Claude Academy course AI Fluency for Scientists (beta). It assumes you have already built the course's five-task benchmark. The lesson teaches that Claude doesn't give exactly the same answer twice, which makes one benchmark run equivalent to a single measurement. A replicate, meaning a repeat under identical conditions, reveals how much the result moves when nothing has changed.

1. Open a new chat, so that nothing you said earlier affects the result.
2. Before sending your first message, turn memory off for this chat only, if it is on. The Help Center explains how.
3. Send this prompt:

```
Run my benchmark.
```

4. Check the reply. You should receive a table of five items, each marked pass or fail, with no questions asked first.
5. Open a second new chat, so that Claude can't reread its first answers. Turn memory off for this chat only as well, if it is on, again before the first message.
6. Send the same prompt.
7. Compare the two tables. Because nothing changed between the runs, any item that changed is noise.
8. Keep both tables. Together they are your baseline for the next time a new model comes out.

The same rule applies to any AI result: run the test twice before believing a change. If a gain is no bigger than the difference between those two runs, it is not a gain.